**Worktree awareness and timed refresh in the status line**

A Claude Code status line command can tell that the user is working inside a linked git worktree, because its JSON input then has `workspace.git_worktree` set; the entries for versions 2.1.97 and 2.1.98 both record this addition. To have the command run again every N seconds, version 2.1.97 introduced the setting `refreshInterval`.